The Zocks listing in the Claude marketplace names eight tools for working with financial advisors' client data. Their names sort into three groups by prefix: `contacts` has two tools, `meetings` has three and `ai_results` has three.

```
contacts_search_contacts
contacts_get_contact_details
meetings_list_past_sessions
meetings_list_upcoming_sessions
meetings_get_transcript
ai_results_list_results
ai_results_get_ai_result
ai_results_get_agent_result
```

Each name starts with its group's prefix and continues with a verb, which is `search`, `get` or `list`.